**With compaction on, can I grab `response.content[0].text` to display Claude's answer?**

Look the block up by its type instead of by position. With compaction, the Claude API's beta feature that summarizes earlier context on the server, `response.content` may hold a `compaction` block as well as the text. In the TypeScript SDK, end your chat function like this:

```typescript
const textBlock = response.content.find(
  (b): b is Anthropic.Beta.BetaTextBlock => b.type === "text",
);
return textBlock?.text ?? "";
```

The type predicate narrows the match to `Anthropic.Beta.BetaTextBlock`, the text block type for responses from `client.beta.messages.create`, and the last line returns an empty string when no text block exists. Use that string for display only; the history still needs the full `response.content`. Compaction is available on Fable / Mythos 5/5.1/5.2, Opus 4.6+ and Sonnet 4.6+.